A script that builds a table of which roles can use which features reports that one role cannot use `chat`, yet people in that role use it. The engineer who wrote the script read the role with the `anthropic_beta_rbac_role_permissions` data source in the Anthropic Terraform provider (public beta) and only looked for rows naming each feature.

The provider's documentation warns about this mistake. A consumer enumerating a role's per-feature grants should treat a blanket row as granting every product-feature entitlement it covers, "or it will under-report the role's effective access." The blanket rows are `organization` grants whose `action` is `capability_access_all` (every product-feature entitlement except `inference_hooks_inspection`) or `capability_access_all_ga` (the subset of those for stable features at permission-check time). The fix is to check for these rows and count the features they cover as granted.